**Finding a root cause while the team decides the next step**

Not every failure needs a pull request. A team may want to know why something breaks and then choose the response itself. With Claude Tag in Slack, the way to avoid unrequested code changes is to state that the expected result is an explanation of the cause and that no patch is wanted. Posted in the channel or thread where the failure is discussed, this is the diagnosis-only prompt:

```text
@Claude why is this failing? Trace it to a cause and post what you find — diagnosis only, no fix.
```